A Claude Code slash command file is a Markdown file with the `.md` extension, and its filename supplies the command name:

```
.claude/commands/
├── review.md           # /review command
├── test.md             # /test command
└── deploy.md           # /deploy command
```

The command-development skill in Anthropic's plugin-dev plugin says that basic commands need no frontmatter. Configuration is optional and is added as YAML frontmatter, a block between `---` lines at the top of the file, with fields such as `description`, `allowed-tools` and `model`.